**I'm reading the spreadsheet analyst sample and can't tell where its list of chats comes from, or how the message bubbles get built. Help?**

Both come from session data. In this Claude Managed Agents (beta) quickstart, built from assistant-ui primitives, the sessions are the thread list: each thread corresponds to a session, which is a running agent instance. Inside a thread, a single reducer takes the session event log and turns it into the messages and tool cards on screen. Events are the messages exchanged between the application and the agent, such as user turns, tool results and status updates. The app lives in `anthropics/claude-quickstarts` at `managed-agents/assistant-ui`.